# Troubleshooting: signing key errors with the Claude Code apt repository

These entries apply to Debian and Ubuntu systems that install Claude Code from its apt repository. The repository is signed, and apt checks it against a key stored at `/etc/apt/keyrings/claude-code.asc`. These commands put the key there and display it:

```bash
sudo install -d -m 0755 /etc/apt/keyrings
sudo curl -fsSL https://downloads.claude.ai/keys/claude-code.asc \
  -o /etc/apt/keyrings/claude-code.asc
gpg --show-keys /etc/apt/keyrings/claude-code.asc
```

A correct setup prints a single fingerprint, `31DDDE24DDFAB679F42D7BD2BAA929FF1A7ECACE`.

**`command not found` from `curl` or `gpg`.** Newly installed systems may lack these programs. Run `sudo apt install curl gnupg`, then start again from the command that failed.

**`No such file or directory` or `no valid OpenPGP data found` from gpg.** The download either failed or returned the wrong content. Make sure the network can reach `downloads.claude.ai`, repeat the `curl` download, and rerun the `gpg` command.

**`Permission denied` from gpg.** The system saved the key so that root alone can read it. This breaks more than the check, since apt reads the key as a non-root user. Make the file readable by all users and run `gpg` again:

```bash
sudo chmod a+r /etc/apt/keyrings/claude-code.asc
```

**`is not signed` from `apt update`.** A root-only key file causes this failure. Run the `gpg` check, and apply the `chmod` command above if it reports `Permission denied`.

**`NO_PUBKEY BAA929FF1A7ECACE` from `apt update`.** This message follows a key download that failed earlier. Fetch the key again and confirm its fingerprint with `gpg --show-keys` before continuing.